The raw-response pattern in the Anthropic Python SDK has three steps. First, send the Claude API request through `client.messages.with_raw_response.create(...)` and keep the result as `raw`. Second, look up a header by name with `raw.headers.get("request-id")`. Third, call `raw.parse()`, which yields the `Message` object that `messages.create()` would have returned. All three steps work from a single request.

```python
raw = client.messages.with_raw_response.create(
    model="claude-opus-5-6",
    max_tokens=1024,
    messages=[{"role": "user", "content": "Hello"}],
)
print(raw.headers.get("request-id"))
message = raw.parse()
```